# How to Receive Raw Video Frames with the Zoom Video SDK for Windows

These steps follow the `video-sdk/windows` skill in the partner-built Zoom plugin (anthropics/knowledge-work-plugins). They use the Raw Data Pipe, the skill's advanced option next to the Canvas API, in which raw YUV420 frames are handed to the application and rendering becomes the application's job.

**Step 1. Write a delegate.** A delegate is a C++ class whose methods the SDK calls. Derive it from `IZoomVideoSDKRawDataPipeDelegate` and override two methods: `onRawDataFrameReceived` for each frame, and `onRawDataStatusChanged` for video turning on or off.

**Step 2. Read the frame.** Each frame arrives as a `YUVRawDataI420*`. Call `GetStreamWidth()` and `GetStreamHeight()` for its size, and `GetYBuffer()`, `GetUBuffer()` and `GetVBuffer()` for its three planes.

```cpp
class VideoRenderer : public IZoomVideoSDKRawDataPipeDelegate {
public:
    void onRawDataFrameReceived(YUVRawDataI420* data) override {
        int width = data->GetStreamWidth();
        int height = data->GetStreamHeight();

        char* yBuffer = data->GetYBuffer();
        char* uBuffer = data->GetUBuffer();
        char* vBuffer = data->GetVBuffer();

        // Convert YUV420 to RGB and render
        ConvertYUVToRGB(yBuffer, uBuffer, vBuffer, width, height);
        RenderToWindow(rgbBuffer, width, height);
    }

    void onRawDataStatusChanged(RawDataStatus status) override {
        // Handle video on/off
    }
};
```

`ConvertYUVToRGB`, `RenderToWindow` and `rgbBuffer` belong to the application, since converting and drawing are its responsibility under this approach.

**Step 3. Subscribe.** Ask the user object for its pipe with `GetVideoPipe()`, which returns an `IZoomVideoSDKRawDataPipe*`. Then call `subscribe` with two arguments, a resolution and an instance of your delegate:

```cpp
IZoomVideoSDKRawDataPipe* pipe = user->GetVideoPipe();
VideoRenderer* renderer = new VideoRenderer();
pipe->subscribe(ZoomVideoSDKResolution_720P, renderer);
```

The skill's example requests `ZoomVideoSDKResolution_720P`, and its delegate reads the width and height from every frame that it receives.